**Briefing for Maintainers of Claude Code Slash Commands**

**Background.** The command-development skill of the plugin-dev plugin, found in the GitHub repository anthropics/claude-plugins-official, has a documentation-patterns reference on building self-documenting, maintainable commands. The reference argues that good documentation makes a command easier to use, maintain and distribute, and that it belongs inside the command file so that users and maintainers have immediate access to it.

**Prerequisites and neighbors.** In the HTML comment that documents a command, REQUIREMENTS sets out dependencies, permissions and environmental setup. RELATED COMMANDS directs readers to similar commands, complementary ones and alternative approaches.

**Problems and history.** TROUBLESHOOTING gathers known problems with their solutions and workarounds. CHANGELOG records what changed and when, highlights breaking changes and offers migration guidance. The reference's template fills these four parts as follows:

```markdown
REQUIREMENTS:
  - Git repository
  - Branch must exist
  - Permissions to read repository

RELATED COMMANDS:
  /other-command - Related functionality
  /another-command - Alternative approach

TROUBLESHOOTING:
  - If branch not found: Check branch name spelling
  - If permission denied: Check repository access

CHANGELOG:
  v1.0.0 (2025-01-15): Initial release
  v0.9.0 (2025-01-10): Beta version
```

**Navigating long commands.** For a complex multi-step command, the reference shows a pattern called commented sections. HTML comments label each part, and a second comment says what that part does:

```markdown
<!-- SECTION 1: VALIDATION -->
<!-- This section checks prerequisites before proceeding -->

Checking prerequisites...
- Git repository: !`git rev-parse --git-dir 2>/dev/null`
```

The last line uses the Bash execution syntax to check for a Git repository. The same example continues with `<!-- SECTION 2: ANALYSIS -->` and `<!-- SECTION 3: RECOMMENDATIONS -->`, each followed by its own descriptive comment.